**What to do when Claude declines to respond**

Sometimes a Claude Messages API call succeeds but Claude declines to answer, and the response reports `stop_reason` as `refusal`. The request can be tried again with another model. Developers have two options for where that second attempt happens: it can be handled server-side, or their own client can send it. In both cases, the model that receives the retry is called the fallback model.